Field technicians at a solar installer upload job notes over weak mobile hotspots, and a Java tool asks Claude to turn them into reports. Connections fail often enough that some calls exhaust their attempts, and the developer wants each call to try a little harder.

The Anthropic Java SDK retries certain errors, connection errors among them, up to two times by default. The count is set on the client with the `maxRetries` method:

```java
import com.anthropic.client.AnthropicClient;
import com.anthropic.client.okhttp.AnthropicOkHttpClient;

AnthropicClient client = AnthropicOkHttpClient.builder()
    .fromEnv()
    .maxRetries(4)
    .build();
```

The value 4 replaces the default of two. It counts retries and excludes the first attempt, just as the default two retries make three attempts in all. Besides connection errors, the retried failures are timeouts and 408, 409, 429 and 5xx responses.